`_make_api_request` is the shared helper for all API calls in the complete example server of Anthropic's mcp-builder Python guide (`anthropics/skills`). It takes an endpoint, an HTTP method that defaults to `"GET"`, and extra keyword arguments. Inside an `httpx.AsyncClient` it sends the request to the base URL constant plus the endpoint with a timeout of `30.0`, calls `raise_for_status()`, and returns the parsed JSON.

```python
async def _make_api_request(endpoint: str, method: str = "GET", **kwargs) -> dict:
    '''Reusable function for all API calls.'''
    async with httpx.AsyncClient() as client:
        response = await client.request(
            method,
            f"{API_BASE_URL}/{endpoint}",
            timeout=30.0,
            **kwargs
        )
        response.raise_for_status()
        return response.json()
```